An operations engineer named Farid is building a dashboard that groups Claude models by family, one tab per family. He needs the exact labels to match on and wonders whether he can treat the set as final.

In the beta Models API of the Claude platform, `BetaModelLine` identifies a Claude model line, such as `opus` or `sonnet`. It takes five string values:

- `"haiku"`
- `"sonnet"`
- `"opus"`
- `"fable"`
- `"mythos"`

The set is not closed: more lines may be added as new values. Farid therefore creates tabs for these five but also writes a fallback branch, so that a `BetaModelLine` value he has never seen lands in a general tab instead of crashing the dashboard.